**`Edit(path)` permission rules in Claude Code**

`Edit(path)` is the Claude Code permission rule that covers all file-editing tools for a given path. It replaces path rules written as `Write(path)`, `NotebookEdit(path)`, or the legacy `MultiEdit(path)`, which file permission checks never consult. For example:

```text
Write(docs/**)   ->   Edit(docs/**)
```

The replacement concerns rules with a path only. A bare rule such as `Write`, with no path, is matched at the tool level and can stay as it is.